**Comparing the Six Risk Categories in the Operations Plugin's risk-assessment Skill**

The risk-assessment skill lives at `operations/skills/risk-assessment/SKILL.md` in anthropics/knowledge-work-plugins, Anthropic's GitHub repository, where it forms part of the Operations plugin. It exists to identify and assess operational risks systematically and to plan how to mitigate them. For sorting those risks it names six categories and lists three examples under each.

| Category | Examples listed by the skill |
|---|---|
| Operational | Process failures, staffing gaps, system outages |
| Financial | Budget overruns, vendor cost increases, revenue impact |
| Compliance | Regulatory violations, audit findings, policy breaches |
| Strategic | Market changes, competitive threats, technology shifts |
| Reputational | Customer impact, public perception, partner relationships |
| Security | Data breaches, access control failures, third-party vulnerabilities |

Several examples sound alike but sit in different categories. Outside organizations appear three times: a vendor cost increase is Financial, a partner relationship is Reputational, and a third-party vulnerability falls under Security. Two kinds of breach are also kept apart, since a policy breach belongs to Compliance and a data breach belongs to Security.

Failures divide along similar lines. A process failure is Operational, whereas an access control failure is a Security matter. Technology shows up on both sides of another boundary, with system outages listed as Operational and technology shifts listed as Strategic. Finally, the word "impact" occurs in two examples: revenue impact counts as Financial, and customer impact counts as Reputational.

The word "operational" does double duty in the skill. It describes the risks that the whole skill addresses, and it is also the name of one of the six categories, alongside Financial, Compliance, Strategic, Reputational and Security.